The 2026 State of AI Agents Report looked at the impact of AI agents outside software engineering, using the late-2025 survey by Anthropic and the research firm Material. The highest-impact use cases beyond engineering included data analysis and report generation, at 60%, and internal process automation, at 48%. The report also found that 56% of organizations planned to implement agents for research and reporting over the next year.